**Refusals and repository errors in Managed Agents sessions from Ruby**

When a Managed Agents session goes idle because of a refusal, Ruby code can recognize that case from the stop reason on the session idle event. Repository problems have their own types among Managed Agents session errors. Both additions reached Anthropic's Ruby SDK on 2026-09-30 in release 1.75.0, which also placed `stop_details` on the idle events.